# How to declare the computer tool on recent Claude models

Tools are declared in the `tools` array of a request, and each computer tool version is identified by a dated `type`. Several recent models refuse the earlier types with a 400, and the rule depends on both model and platform.

**Step 1. Find the model and platform.**

- Claude Opus 5.5 rejects `computer_20251124` on the Claude API.
- Claude Opus 5.6 and Claude Sonnet 5.6 reject `computer_20251124`, and Amazon Bedrock is included.
- Claude Sonnet 5.5 rejects `computer_20251124` on the Claude API and Google Cloud, while Amazon Bedrock still accepts it.
- Claude Haiku 5.5 rejects `computer_20250124` on the Claude API and Google Cloud.

**Step 2. Confirm the cause from the message.** For Claude Opus 5.5 the text below is followed by `Did you mean one of` and the accepted types:

```
'claude-opus-5-5' does not support tool types: computer_20251124.
```

Claude Sonnet 5.5 reports it this way:

```
'claude-sonnet-5-5' does not support tool types: computer_20251124.
```

**Step 3. Swap in the newer type.** In each rejecting case, the replacement is `computer_toolset_20260801`. A Claude Opus 5.5 request declares it without a beta header, a `name` or a display size:

```json
{
  "model": "claude-opus-5-5",
  "max_tokens": 1024,
  "tools": [{"type": "computer_toolset_20260801"}],
  "messages": [{"role": "user", "content": "Open the settings window."}]
}
```

**Step 4. On Claude Haiku 5.5, look for `fallbacks` too.** That model offers no server-side fallback, so a request carrying a `fallbacks` list still returns 400 after the tool type is fixed. Remove the list.